**Q: Summary judgment stage. How does `/claim-chart` read the cells?**

For a motion for summary judgment (MSJ), the `/claim-chart` skill in Anthropic's claude-for-legal Litigation Counsel plugin asks one question of every element in the civil chart: is there a genuine dispute of material fact? Two cell states matter most. A cell marked `supported` for the movant, the party bringing the motion, counts as "summary-judgment ammunition" provided there is no contradicting evidence. A cell marked `disputed` is treated as "MSJ-defeating." In the skill's example contract chart, the existence of the contract is `supported` with nothing contradicting it, while the plaintiff's performance is `disputed` because deposition testimony says "they never delivered Phase 2."